**Q: Quick rundown: where do agents, hooks and MCP configs need what, per create-cowork-plugin?**

Anthropic's create-cowork-plugin skill gives an implementation guideline for each. An agent needs a description containing `<example>` blocks that show its triggering conditions, plus a system prompt in the markdown body. Hooks configuration goes in `hooks/hooks.json`, and the skill prefers prompt-based (LLM-driven) hooks for complex logic. MCP configs go in `.mcp.json` at the plugin root, and any required environment variables should be documented in the README. Hook script paths and local MCP server paths both use `${CLAUDE_PLUGIN_ROOT}`.